# Case study: a data analysis tool moves from Amazon Bedrock to Claude Platform on AWS

A small team maintained a tool that answered questions about spreadsheets using Claude on Amazon Bedrock. They moved it to Claude Platform on AWS, where Anthropic runs the inference and AWS handles identity and billing.

**Motive.** The team wanted code execution in Anthropic's managed sandbox. They also valued getting new models and features typically on the same day as the Claude API, and reaching more Claude API beta features through the `anthropic-beta` header. They read the platform's feature limitations first, because both of those benefits are bounded by them.

**What they could keep.** Their service authenticated through AWS IAM with SigV4, and that method remained available, although the service name in the signature changed to `aws-external-anthropic`. AWS was still the invoicing party, and AWS commitment retirement continued. Finance needed to know about one difference: charges moved from the native AWS service channel to AWS Marketplace.

**First obstacle.** The opening test failed with a federation error, and so did every retry. Their AWS account was new to Claude Platform on AWS and needed outbound web identity federation enabled, a one-time step per account that Bedrock does not require.

**Second obstacle.** The next test returned a 403 `permission_error`, and its message named `sts:GetWebIdentityToken`. The role's custom policy granted the `aws-external-anthropic` actions and no STS actions. A caller missing either `sts:GetWebIdentityToken` or `sts:TagGetWebIdentityToken` receives this error, so the team granted both.

The two failures were fixed in different places. The federation error called for an account setting, and the 403 called for an edit to the calling principal's IAM policy.